A UX lead ships a Claude Code plugin named `acme-ui-kit`, and the tip that recommends it opens awkwardly with "Working with Acme Ui Kit?" She considers renaming the plugin just to improve the sentence.

Renaming isn't needed. The optional `topic` string in the plugin's `relevance` object in `marketplace.json` fills the blank in "Working with *topic*?" in the spinner tip. When it is omitted, Claude Code defaults to the plugin name with each hyphen segment capitalized, which explains her wording. She sets it directly:

```json
"relevance": {
  "topic": "design",
  "signals": { "filesRead": ["**/*.css"] }
}
```

A topic is often a product name such as `Terraform`, and a domain such as `design` suits a plugin whose name doesn't sound natural as a topic. The maximum is 64 characters, and a longer value invalidates the whole plugin entry.